Thinking blocks produced by a model that lacks preserved thinking hold no conversation record, which leaves the Claude API's prefix check nothing to verify. Replaying traffic made of such blocks will never show a break, even if earlier turns were rewritten. Record the test conversations on the model you are targeting instead. To confirm where a capture came from, read the model ids that the replay script `drop_block_probe.py` prints.